Midway through a nightly run, a job that syncs Claude Code rules for a media company's video team logs a `503`. The on-call engineer cannot tell whether the change went through and hesitates to run the job again.

With the Claude Code Managed Settings API, a write to `POST /v1/organizations/claude_code/managed_settings/rbac_groups/{rbac_group_id}` that returns `503` may have applied. She should not read the status as proof that the RBAC Group's stored settings are unchanged. Retrying the write is safe, so she can send the same request again and let the job retry on `503` in future.

The retry carries the same full `settings` document, the organization-level Admin API key with the `write:claude_code_managed_settings` scope, and the header `anthropic-beta: ce-claude-code-managed-settings-2026-10-06`. The API is in beta and open to Claude Enterprise organizations only.